An independent planner takes on small private dinners one month and large corporate programs the next. While browsing the Claude marketplace she sees an events connector and asks what kind of product sits behind it and whether it suits both sizes of job.

The product is RSVPify. On its listing, RSVPify describes itself as "the event operations platform built for organizers who need simplicity, speed, and powerful automation across the entire event lifecycle." The stages that it names run from online invitations and registration to ticketing and check-in.

On the question of size, RSVPify says it handles everything "from intimate gatherings to large-scale enterprise programs," a range that spans both kinds of work she does. These are the company's own descriptions of its platform. The connector is what lets her run those event operations with Claude.